**Organization-level account deletion for Claude for Work and the API**

Organization-level account deletion means deleting an organization's entire Claude for Work account (Team or Enterprise plan) or its Anthropic API account. Anthropic's Support team helps with this kind of deletion. The request has one firm condition, which is that it must be made by the account's Primary Owner. A member or an Owner who wants the organization's account deleted therefore needs the Primary Owner to reach out to Support.